**How does the Claude Console decide whether my new key is a personal key, a service account key, or a workspace key?**

It goes by the **Linked account** setting that you pick while creating the Developer API key, which is the kind of key that calls Claude. Each choice produces a different type:

- Linking the key to yourself gives you a personal key.
- Linking it to a service account gives you a service account key.
- Choosing **Not linked** gives you a workspace key.

Be careful with that last option. Workspace keys are legacy, so a new integration should be linked either to you or to a service account.